**Where do group IDs for plugin installation settings come from?**

*Plugins API, Claude Enterprise. I want to set a plugin's availability for one group. Where do I find the group's ID?*

Get it from the group endpoints of User management. They supply the group IDs, which carry the prefix `rbac_group_`, and those are the IDs used in Plugins API installation settings. An installation setting controls who can use an organization-owned plugin, and it can apply to the whole organization or to a single group. The usual order is to look up the group through User management first, then set the group's installation setting with `POST /v1/organizations/plugins/{plugin_id}/installation_settings/{target}`. That write needs an Enterprise Admin API key, and the `write:plugins` scope is accepted for it.